"Just click Request tier increase," a former colleague told the engineer of a farm co-op's crop-advice tool. The tool runs on Claude Platform on AWS, harvest questions are piling up, and the engineer needs more capacity. That label isn't the one used on his platform.

On Claude Platform on AWS, the **Rate limits** page in the Claude Console offers a button called **Request higher limits**. It covers requests for higher rate limits and for a higher spend cap, the monthly maximum on API spending.

Using it takes permissions in two places. In the Claude Console, the engineer needs the Admin role. He also needs both of these IAM actions:

```
ListAccountRateLimitIncreaseRequests
CreateAccountRateLimitIncreaseRequest
```

The role alone isn't enough, and neither are the IAM actions alone. He should have both in place before he tries to file the request.